**The Skill tool use in the Claude Agent SDK message stream**

A Skill tool use is how a skill invocation by Claude appears in the Claude Agent SDK message stream. Skills are capabilities packaged as `SKILL.md` files, and Claude chooses them when a request matches their description. The tool calls made while running the skill come after the Skill tool use. With a `security-check` skill that scans a codebase for vulnerabilities, those are `Read` calls on the project files, and the run ends with a `success` result carrying the findings.